**Sending more than five images to Claude at once (July 2024 limits)**

Someone with twelve images to submit together would have exceeded the claude.ai cap, which stood at 5 images per turn, but stayed within the larger allowance of 20 images per request. That higher figure belonged to the Claude API. Both numbers were reported in the Claude Cookbook's retrieval augmented generation guide of July 2, 2024, which dates from the older Claude 3 models, so they describe the limits of that period.